On Thursday morning, Diego notices that far more people than usual are talking online about the museum whose publicity he handles. Nobody on staff launched anything that week, and he needs to find out what set it off.

If he has the Brand24 app in Claude, he can ask: "What caused this spike in mentions?" A spike is a sudden increase in how often a brand is mentioned. According to the Brand24 listing in the Claude marketplace, this question helps a user quickly identify the events behind sudden increases in visibility. Brand24 is a social listening app, and Claude's answer is based on the user's Brand24 data. For Diego, asking the question in a conversation takes the place of digging through dashboards or manually analyzing the mentions to trace their origin.